By default, a Claude Code self-hosted environment (Team and Enterprise plans, public beta) sends no Anthropic operational metrics to `http-intake.logs.us5.datadoghq.com`, so that host can stay out of the egress rules for runners and session containers. Port 443 access to it becomes necessary only once the metrics are switched on, which takes this environment variable:

```
CLAUDE_CODE_BYOC_ENABLE_DATADOG=1
```